When a firm's figures and its fund administrator's net asset value (NAV) disagree, each break needs an explanation. One approach has code do the reconciliation across four areas (positions, prices, accruals, and fees) while agents propose a root cause for every break that turns up. Anthropic lays out this arrangement in its guide "The AI investment firm", in the use case titled "Checking the administrator's NAV".